Some lookup requests from Claude to Daniel's inventory bot say how many matches to return, and others leave the number out. His handler assumes the number is always present. The Claude Cookbook recipe "Tool search with embeddings" (November 24, 2025) handles both cases. Its `tool_search` tool, which Claude calls to discover other tools, has a required `query` and an optional `top_k`. The Python loop therefore indexes the first directly and gives the second a default of 5:

```python
if tool_name == "tool_search":
    query = tool_input["query"]
    top_k = tool_input.get("top_k", 5)
    tool_references = handle_tool_search(query, top_k)
```

`tool_input` is the `input` of Claude's `tool_use` block. `handle_tool_search` is the application's own function, which runs semantic search and returns `tool_reference` blocks naming the matching tools. The recipe uses `claude-sonnet-5-5` with the beta header `advanced-tool-use-2025-11-20`.